An agent that takes advice from an advisor model but has no subagents can stay that way when it moves from `coordinator` to `multiagent_20261001` in Claude Managed Agents (beta). Switching off only `subagents.inline_agents`, the setting for self-defined subagents, returns a 400 error when the request lists no agents. Turn off delegation as a whole, and workflow runs too if they're unwanted, in the migration update itself:

```json
{
  "multiagent": {
    "type": "multiagent_20261001",
    "subagents": { "type": "disabled" },
    "workflows": { "type": "disabled" },
    "advisor": { "type": "enabled", "model": "claude-opus-5-6" }
  }
}
```

Neither the type nor advisor models exist on Amazon Bedrock.